An engineer at a logistics firm builds the company's own Claude Code plugin. It reads a few environment values, writes one, and prints log lines. She asks whether a plugin an employee installed could intercept those calls and hand back a different value.

With the sec-default mod seated, those calls skip such plugins' hooks. Plugins a person installs sit in the user tier, beneath the organization's prepend tier and above its append tier. For an organization's own plugin, sec-default lets environment reads, writes and log lines (its `env.get`, `env.set` and `ui.log` rows) continue past the user tier's hooks. Continuing past that tier is this move:

```ts
next.to(e, "append")
```

As a result, her plugin's `$.env.get` is answered with the environment as written.